During a pull request discussion, a data engineer named Adaeze asks Claude to run a shell command, and the command never executes. She has written no rules about commands, so she wants to know what stopped it.

In Claude Code Action, the GitHub action that runs Claude on pull requests and issues, the outcome depends on the permission mode. Auto mode is the default. In auto mode, a safety review decides any Bash command that no allow rule covers, and that review can block the command. With `--permission-mode acceptEdits` or `default`, most Bash commands are denied unless allowed.

Adaeze can cover the commands she needs with an allow rule, passed through `claude_args`:

```yaml
claude_args: |
  --allowedTools "Bash(npm:*),Bash(git:*)"  # Allows npm and git commands without asking
```

In auto mode, commands outside her rules still go to the safety review.